Two otherwise identical Claude API requests can be billed differently depending on where inference is allowed to run. For Claude 4.6 and later models, such as Claude Sonnet 5.6, the request routed globally pays standard prices. The one restricted to US-based infrastructure pays 1.1 times the standard rate in every token category: input, output, cache write and cache read. Prompt caching tokens get no exemption. The parameter that makes the difference is `inference_geo`, set to `"global"` or `"us"`.